An IT administrator at a game studio hesitates over the Google Cloud example for Claude apps gateway, the service that signs Claude Code users in and forwards their model requests. The example signs people in through Google Workspace, and his studio keeps staff accounts in a different system. He assumes he would have to redo the whole deployment.

He doesn't. Google Workspace is only the example's identity provider (IdP). Any IdP that complies with OpenID Connect (OIDC) works, and the only part of `gateway.yaml` that changes is the `oidc` block. For Google Workspace it begins like this:

```yaml
oidc:
  issuer: https://accounts.google.com
  client_id: <your-oauth-client-id>
  client_secret: ${OIDC_CLIENT_SECRET}
  allowed_email_domains: [example.com]
```

He rewrites that block for his own provider and leaves the rest of the file alone. The example remains a starting point to adapt rather than a supported production deployment.